A junior backend developer, Tomás, is writing his first server that talks to Zoom, and he is unsure what order his startup code should follow. The Rivet SDK skill in the partner-built Zoom plugin for Claude checked Zoom's Rivet sample repositories and confirmed a three-step lifecycle. First, each module client is instantiated with auth options and receiver options; the receiver is the server side that takes in incoming requests. Second, handlers are registered before or near startup. Third, the receiver/server is bootstrapped with this call:

```js
client.start()
```

For Tomás, that means creating the client with both kinds of options, attaching his event handlers, and then calling `client.start()`. The order is a pattern the skill observed in the samples, and the skill advises treating those samples as patterns and not as a strict source of truth.